# Office hours: a long-running research agent on Claude Fable 5.2

**My agent rewrites its system prompt at each phase of a task. Why does that matter now?**
Claude Fable 5.2 runs a prefix check on Messages API requests. Every `thinking` block is bound to what came before it: the `system` prompt, the `tools` and the earlier messages. Alter any of them, send the block back, and by default the request gets a 400 error that repeats however often you resend the same body.

**Does every integration have to deal with this?**
No. When Claude Code, claude.ai, Claude Managed Agents or the Claude Agent SDK manages the history, nothing changes. Your agent assembles `messages` itself, so the work is yours: only append to the history, and keep `system` and `tools` frozen for the session. Test for prefix check failures against `claude-fable-5-2` before production traffic moves.

**How do I give new instructions or tools at each phase?**
Use mid-conversation system messages, which are `role: "system"` messages added to the history as it grows. Confirm first that your platform offers them.

**The transcript gets long. Can I delete old turns?**
Deleting them in your code changes the messages that later thinking blocks depend on. Trim with server-side compaction or context editing instead.

**At the end I need the `save_report` tool called. What do I send?**
Where mid-conversation system messages are available, append one after the latest `user` turn. It should name the tool, state that the call is required for this turn, and tell Claude to start its response with the call:

```text
Calling save_report is required for this turn. Open your response with that call.
```

No earlier turn is touched, so prompt cache hits and thinking blocks remain valid.